**Tidying a quote before looking it up**

A data journalist passes the passages that Claude quotes from a city budget PDF straight into a text search over the file. Printing one in raw form, he notices a space at the end and stray line-break characters.

Those strings are the `cited_text` field of Claude API citations, which holds the passage quoted from the document. In the output of the Claude Cookbook's Citations notebook, `cited_text` includes trailing spaces and `"\r\n"` line breaks. Before searching with PyMuPDF, a third-party Python PDF library, the notebook cleans the string in two steps. It removes `"\u0002"` characters with `replace`, then trims surrounding whitespace with `.strip()`:

```python
text_to_find = citation.cited_text.replace("\u0002", "")
text_instances = page.search_for(text_to_find.strip())
```

In this code `citation` is a `page_location` citation, the type used for PDFs, and `page` is a PyMuPDF page. Even after cleaning, the search may return no match, so check `text_instances` first.